**Q: I'm poking around in our plant profile. Where exactly should I find the floor layout that claude-for-manufacturing saved, and why is it allowed on the plant setup page?**

Look in the `## Plant context` block of the profile. Anthropic's claude-for-manufacturing plugin puts the layout there under a heading of the form `### Floor layout - <site>`, one per site, placed after the profile's other sections. The contract's worked example uses a site called Fairview:

```
### Floor layout - Fairview
```

The plant setup page accepts it because of what it leaves out: a floor layout holds no rate value and no email address. A plant with several sites has one such heading for each site whose layout was saved.